An invite to a Claude Enterprise organization can carry group assignments for the invited person. Permission to create invites is not sufficient for that, and neither is permission to manage groups by itself. When setting up the Enterprise Admin API key that sends such invites, select two scopes: `write:members` and `write:rbac_groups`.